**Aren't Claude Code's plan file names just random words?**

They used to be, but Claude Code 2.1.111 started naming plan files after your prompt instead of using purely random words. An example name is `fix-auth-race-snug-otter.md`.

That release added another small convenience on the command line. When `claude <word>` is invoked with a near-miss typo, Claude Code suggests the closest matching subcommand. Typing `claude udpate`, for instance, produces the message "Did you mean `claude update`?"